**`client.messages.create` for image prompts in the Anthropic Python SDK**

`client.messages.create` is the Python SDK call that the Claude Cookbook vision notebook (published May 8, 2024) uses to send every image prompt to the Messages API. It receives three arguments there: `model=MODEL_NAME`, with `MODEL_NAME` set to `"claude-opus-5-5"`; `max_tokens=2048`; and `messages=message_list`, a list of turns whose `content` holds the image and text blocks. Because the response may lead with a thinking block, the notebook reads text blocks by type instead of by position.

```python
import base64
from anthropic import Anthropic

client = Anthropic()
MODEL_NAME = "claude-opus-5-5"

with open("140.png", "rb") as f:
    data = base64.b64encode(f.read()).decode("utf-8")

message_list = [
    {
        "role": "user",
        "content": [
            {"type": "image", "source": {"type": "base64", "media_type": "image/png", "data": data}},
            {"type": "text", "text": "What speed am I going?"},
        ],
    }
]

response = client.messages.create(model=MODEL_NAME, max_tokens=2048, messages=message_list)
print("".join(block.text for block in response.content if block.type == "text"))
```